An account executive at a software reseller has Claude on a Google Meet call with a prospective customer. She types a question for Claude into the call chat and gets no answer, though she has seen it answer questions in internal meetings. She wonders if something is broken.

This is how Claude Meetings, Anthropic's beta feature for Claude Team and Enterprise plans, behaves when outside guests are present. On such calls, Claude takes notes but doesn't reply in the call chat. Her prospect counts as an outside guest, so she still gets notes from the meeting, without chat replies. Whether Claude joins guest calls at all is a separate setting: it is on by default on Team plans, where an Owner can turn it off, and on Enterprise plans an Owner turns it on.